**How to page through all versions of a skill with curl**

The Claude API's List Skill Versions endpoint returns results one page at a time. These steps collect every version of a single skill.

**Step 1: request the first page.** Put the skill's identifier in `SKILL_ID` and your key in `ANTHROPIC_API_KEY`, then run:

```bash
curl https://api.anthropic.com/v1/skills/$SKILL_ID/versions \
    -H 'anthropic-version: 2026-10-21' \
    -H "Authorization: Bearer $ANTHROPIC_API_KEY"
```

**Step 2: choose a page size if the default doesn't suit.** With no `limit` query parameter, the page size is 20. Any number from 1 to 1000 can be set instead.

**Step 3: read the response.** The body holds `data`, an array of `SkillVersion` objects, and `next_page`, which is a string token or `null`. Keep the items in `data`.

**Step 4: follow the token.** When `next_page` contains a string, send that value back in the optional `page` query parameter. Here it has been saved in `NEXT_PAGE`, and the page size is 100:

```bash
curl "https://api.anthropic.com/v1/skills/$SKILL_ID/versions?limit=100&page=$NEXT_PAGE" \
    -H 'anthropic-version: 2026-10-21' \
    -H "Authorization: Bearer $ANTHROPIC_API_KEY"
```

**Step 5: stop at `null`.** Repeat steps 3 and 4, each time using the token from the most recent response. A response whose `next_page` is `null` means that no more results are available, so the collection is complete.